Someone adapting Anthropic's clinical-note-extract skill may wonder whether one of its extraction rules, such as one note per call or null by default, can be loosened for a given use case. The skill's own guidance is that the answer is usually no. The document meant to be read for that decision is `failure-modes.md`, the evidence catalog kept with the skill in the healthcare plugin of anthropics/healthcare on GitHub.